**Removing one MCP server while keeping the rest**

To take a single MCP server off a Claude Managed Agents session (beta), send the list of servers that should remain. Nothing is merged: the submitted array simply overwrites the stored one, which also explains why submitting only a new entry wipes out the existing ones. So fetch the current state with `GET`, edit the array, and return all of it with `POST` while the session is `idle` and no workflow run is open. This read-modify-write cycle applies equally to `mcp_servers` and `tools`.